**`"trigger": {"type": "input_tokens", "value": ...}`**

The `trigger` object sits inside the `compact_20260112` edit and holds the threshold for threshold compaction, the beta Messages API feature (header `compact-2026-01-12`) that summarizes older context partway through an ordinary request. Its `type` is `"input_tokens"` and its `value` is the token count. With the Python setting below, the Claude API compacts once input tokens reach 100,000. The default starting point is 150,000 input tokens.

```python
context_management={
    "edits": [
        {
            "type": "compact_20260112",
            "trigger": {"type": "input_tokens", "value": 100000},
        }
    ]
}
```